**Where do I turn on Smart Recording for Zoom MCP?**

Open the Zoom web portal and go to **Admin → Account Management → Account Settings → AI Companion**. Enable **Smart Recording** there, and enable **Meeting Summary** in the same place. Both belong to AI Companion, and the OAuth setup guide in the partner-built Zoom plugin (part of Anthropic's knowledge-work-plugins repository) lists them together when preparing an account for the Zoom MCP server, the Model Context Protocol server that gives Claude access to Zoom meetings and recordings. The guide describes the two features as prerequisites for useful semantic search, meeting assets and transcript-rich recordings.